Wingify is a plugin listed in the Claude marketplace at claude.com/marketplace/plugins/wingify. According to its listing, it helps teams do three things directly from Claude: analyze experimentation performance, review behavior insights, and manage testing campaigns. The tagline on the listing reads "Optimize digital experiences directly from Claude and supercharge your CRO workflow." Users install it through the "Add to Claude" link on that page.